**Why an old team note about stopped turns is out of date**

Devraj leads a data team whose internal wiki says that if Claude Code stops dead with `Path contains null bytes`, people should resend their prompt. A new hire has never seen that message, and Devraj wants to know whether the note still applies.

It describes Claude Code before v2.1.281. In those versions, a null byte in a Read, Write, Edit, or NotebookEdit path ended the whole turn with an error naming `Path contains null bytes`, and the tool never ran.

Now only the tool call fails, and the turn carries on. Claude receives a result such as this one, which names the tool and the argument:

```text
Read file_path cannot contain null bytes (\0). Remove the null byte and try again.
```

The user has nothing to fix. Devraj can mark the wiki note as applying only to versions before v2.1.281.